**Q: I'm new to this and curious about pushing chat messages into Claude Code, but I'd rather not set up a Telegram or Discord bot yet. Is there a way to try it out first?**

Try the fakechat quickstart. It is a hands-on demo of the plugin flow for Claude Code channels, meant to be used before you connect a real platform.

Some background helps here. A channel is an MCP server that pushes events into your running Claude Code session, and you install it as a plugin. The research preview includes Telegram, Discord and iMessage, and each supported channel is a plugin that requires Bun. Channels need Anthropic authentication through claude.ai or a Console API key, and Team and Enterprise organizations must explicitly enable them.